PwC's executive assistant in Claude Code, which was built from Claude skills and Claude plugins and turns a question into a branded deck, did not stay with the team that created it. Partner Ussama Baggili said in Anthropic's customer Q&A that his team started providing the assistant to PwC's leaders so that they could use it across the organization.